`prefix_diff.py` reports on content and on thinking separately. This Python script diffs consecutive captured Claude API requests for preserved thinking (models such as Claude Opus 5.5 or later and Claude Fable 5.2). Its `MATCH` or `MISMATCH` result excludes the `thinking` blocks themselves. Those are covered by the `!` chain line, printed as `CHAIN-BREAK`. That line marks a real break and is counted in the script's exit status, so it has to be read together with the verdict rather than taken as a warning.